On-demand compaction carries Beta status on Claude Models on Google Cloud and on Microsoft Foundry, and the Messages API is the API listed as supporting it there. The status is the same for the Anthropic managed and Google managed Google Cloud offerings and for Foundry hosted on Anthropic or Azure, though supported models differ on the Azure-hosted offering. The feature returns a conversation summary when a request sends the `compaction` parameter with the `compact-2026-09-04` header.